Claude Code is installed, the repository is open, and a newly hired mobile developer has no idea what to ask first. Three tasks make good use of a new user's first 10 minutes with Claude Code, Anthropic's AI coding agent, and none of them needs setup. The brackets stand for real names from his repository.

- To fix something annoying, he can ask "the test in [file] is flaky — figure out why".
- To get oriented in code he didn't write, he can ask "walk me through how [module] works".
- To sanity-check before a push, he can ask "look at my working diff and tell me what looks risky".

He starts from the Code tab in Claude Desktop by picking his repo, or by running `claude` in a terminal after a `cd` into it. He can also pick a bug he has been avoiding and paste in its error message.